**Q: What should a sane handler for `workflow_run.error` do? Can I write its message to our logs?**

**A:** Log it, then branch on the run ID. In Claude Managed Agents (beta), this event reports either an error of a workflow run or a start the server refused. Its `error` holds a `type` and a `message`, and the message is safe to log. In Python, with events as JSON dictionaries:

```python
if event["type"] == "workflow_run.error":
    print(event["error"]["type"], event["error"]["message"])
    if event["workflow_run_id"] is None:
        print("no run started")
```

With a non-null ID, keep tracking the run, because this event isn't its end. A run that ends in `error` receives this event first, with the same error, and then `workflow_run.status_ended`.